Seeing a complete error body from the `ant` CLI after asking for a single field means the filter expression found no match in the Claude API's response. In that situation `ant` falls back to printing the entire body. The flag that carries the filter is `--transform-error`, as in `--transform-error error.message`, and its companion for formatting errors is `--format-error`. They mirror `--transform` and `--format`, except that they operate on error responses.